**Q: I'm the Primary Owner of our Claude Enterprise org, so I assumed I could switch any feature on or off. Is there anything I can't change?**

Yes. Above your own settings sit platform-level overrides, the first of the four levels that determine feature access in a Claude Enterprise organization. Anthropic may force-enable or force-disable some features for your organization as part of your contract, and those can't be changed in organization settings.

An override can go either way: a feature may be held on, or it may be held off. The levels that come after it are the organization-level setting, which Owners and Primary Owners control, then custom role permissions, and finally each member's own user-level setting.